# Decision guide: find or build an MCP server for Claude Code

An MCP (Model Context Protocol) server connects Claude Code to an outside tool, database, or API. Four questions settle whether you need one and where it should come from.

**1. Do you keep pasting data from another tool into the chat?**
If text from an issue tracker or a monitoring dashboard regularly travels through your clipboard, connect a server. Claude then reads and acts on that system directly and no longer depends on what you paste.

**2. Does a connector already exist?**
Look in the Anthropic Directory at claude.ai/directory, which lists reviewed connectors. They run on the same MCP infrastructure as Claude Code, so every remote server in the listing can be added with `claude mcp add`.

**3. Do you trust the server?**
Verify this for each server before you connect it. A server that fetches external content can expose you to prompt injection risk.

**4. Is there nothing that fits?**
Build your own, and let Claude produce the scaffold with the official `mcp-server-dev` plugin. Start `claude` in a terminal and enter this at the Claude Code prompt:

```
/plugin install mcp-server-dev@claude-plugins-official
```

A panel opens. Choosing **Install for you (user scope)** makes the plugin available in all your projects, and the message `Plugin is now active.` confirms the install. Then run the plugin's build skill:

```
/mcp-server-dev:build-mcp-server
```

Claude asks about your use case and scaffolds one of two kinds of server: a remote HTTP server or a local stdio server.